`mcp.fetch_status`, an attribute on the `agent.query` root span that the Claude for M365 add-in sends to a custom OpenTelemetry collector, reports how reading the list of the user's Claude account connectors ended:

- `success`: the add-in read the list.
- `error`: a request was refused or failed.
- `timeout`: a response took more than 5 seconds.
- `no_auth`: there was no Claude sign-in token to send.
- `not_attempted`: the load had not finished by the end of the turn, or the add-in does not load Claude account connectors, as on a third-party platform connection, including one managed from the Enterprise Admin Console.